**Q: I'm new to evals. When Claude grades an answer, should I just ask it for a one-word verdict?**

The Claude Cookbook recipe "Building evals" (March 3, 2024) asks for two steps instead: reasoning first, verdict second. Its grader prompt gives Claude an answer and a rubric (the criteria for correctness) and ends with this instruction:

```
First, think through whether the answer is correct or incorrect based on the rubric inside <thinking></thinking> tags. Then, output either 'correct' if the answer is correct or 'incorrect' if the answer is incorrect inside <correctness></correctness> tags.
```

You still get a one-word verdict, but it comes after Claude has been asked to work through the rubric in `<thinking></thinking>` tags. Because the label sits in its own `<correctness></correctness>` tags, the recipe's Python code can extract it and ignore the thinking.